**Q: The ip-legal portfolio register shows our §8 as "filed," so the USPTO has accepted it, right?**

Not necessarily. In the portfolio skill of Anthropic's claude-for-legal repository, a §8 trademark declaration shown as "filed" means that someone told the skill so. The skill does not read office records, and it does not verify deadlines against the USPTO TSDR, WIPO or any other registry. It computes deadlines from the dates it is given. In the skill's words, "The register is a working copy; the registry is the source of truth." Confirm that the filing was accepted through TSDR or your IP management system.